**Code review: a Claude API streaming pull request in TypeScript**

The change under review moves a service to `claude-opus-5-6` and adds a weather tool. The project pins `@anthropic-ai/sdk` to a release below 0.136.0.

**Comment 1: the thinking configuration.**

```typescript
thinking: { type: "enabled", budget_tokens: 8000 },
```

The `enabled` form with `budget_tokens` belongs to older Claude models. Fable and Mythos 5/5.1/5.2, Opus 4.6+ and Sonnet 4.6+ use `thinking: {type: "adaptive"}`, and Claude Opus 5.6 answers a `budget_tokens` request with a 400. Either switch to the adaptive form or delete the line: on Opus 5+ and Sonnet 5+ an omitted `thinking` parameter yields adaptive thinking.

**Comment 2: where the eager flag sits.** The author passed `eager_input_streaming: true` inside the `betaZodTool` call. That option form is for 0.136.0 and later. At the pinned version, spread the helper's result and attach the flag:

```typescript
const getWeather = {
  ...betaZodTool({
    name: "get_weather",
    description: "Get current weather for a location",
    inputSchema: z.object({ location: z.string() }),
    run: async ({ location }) => `72°F and sunny in ${location}`,
  }),
  eager_input_streaming: true,
};
```

Keep the flag. It makes tool input stream during generation, whereas without it each parameter is buffered by the API and `input_json_delta` shows up all together at the end.

**Comment 3: one loop is too few.** The beta tool runner is created with `client.beta.messages.toolRunner` and `stream: true`, which is right, but the consumer reads:

```typescript
for await (const event of runner) { /* checks event.type */ }
```

Iterating the runner produces one message stream per iteration, so events need a nested loop:

```typescript
for await (const messageStream of runner) {
  for await (const event of messageStream) { /* checks event.type */ }
}
```